An engineer on a game-studio build bot is annotating an architecture map. Each outbound API path gets a note on how data is handled. The bot uses Claude Managed Agents (beta, header `managed-agents-2026-04-01`) with vaults holding each developer's third-party credentials, and he wants to know which paths the Managed Agents data-handling terms attach to.

The terms apply to these endpoints:

```
/v1/agents
/v1/sessions
/v1/environments
```

All three get the same note. They are not eligible for zero data retention (ZDR), apart from self-hosted Managed Agents under Legacy ZDR, and they are not eligible for HIPAA. A further line is worth adding beside `/v1/sessions`, the path where the bot creates sessions and passes `vault_ids`: sessions are stateful, and their transcripts stay until someone deletes them.